Zero searches and zero catalog calls occurred across all runs of a Claude Sonnet 5 triage test with up to 502 tools. The agent handled its 20 issues using just the two tools it always had loaded. For that reason the numbers, $1.02 with everything loaded and $0.56 with the extras deferred at the largest size, price unused definitions and nothing more. They include no case of looking up and calling a deferred tool. This limit applies to Anthropic's August 2026 measurement of tool search with `defer_loading`.